**Worked Example: From Research and a Spec to Tasks with the Notion Plugin**

Consider a developer whose team keeps its planning material in Notion. She has installed the Notion plugin from the Claude marketplace on claude.com, a Claude Code plugin that bundles Notion Skills with the Notion MCP server so that the team's workspace is available inside Claude Code.

Her first step is to locate the specification for a feature she has been assigned. She uses the slash command for finding content across the workspace:

```
/notion-search
```

Next she needs data that the team stores in a Notion database, so she turns to the command that pulls data from databases:

```
/notion-query-database
```

Along the way she has gathered findings from researching possible approaches. The plugin includes a Notion Cookbook skill called Research Documentation, whose purpose is structuring research findings, so it matches this part of her work. To draft a new document in Notion, she has another command available:

```
/notion-create-page
```

The last piece is the specification itself. Spec to Implementation, another of the plugin's Notion Cookbook skills, is designed for turning specifications into actionable tasks, which makes it the fitting skill for breaking her feature spec into work items.